**Q: I take it the memo from `/ip-legal:fto-triage` isn't something to quote in a letter to the patent holder?**

Right. The freedom-to-operate triage skill in Anthropic's claude-for-legal ip-legal plugin treats its memo as a privileged research document. Quoting outputs to counterparties or non-privileged audiences is on its list of things the skill does not do, and a patent holder on the other side of a dispute or negotiation is a counterparty.

A related instruction applies when the user's Role is Non-lawyer: Claude is told to flag that the triage should not be forwarded to non-attorney third parties.